With nine students and a full docket, Professor Okafor asks whether her strongest third-years could send some work out without her sign-off. The answer depends on the document, and the Review gates table in a guide written by `/legal-clinic:build-guide` (legal-clinic plugin, Anthropic's claude-for-legal repository) spells it out. A gate states whether a work product needs supervisor review.

```markdown
| Work product | Gate |
|---|---|
| Intake summary | [gate] |
| Memo (internal) | [gate] |
| Client letter — routine | [gate] |
| Client letter — substantive | supervisor (fixed) |
| Draft filing | supervisor (fixed) |
| Court-facing status | supervisor (fixed) |
| Research roadmap | [gate] |
```

Three gates are fixed to the supervisor: substantive client letters, draft filings and court-facing status. She cannot override them. The other four rows, covering the intake summary, internal memo, routine client letter and research roadmap, are filled in from her choices.